The `audio` group is what the ElevenLabs <> Claude cookbook, in anthropics/claude-cookbooks, tells Linux users to check when its voice assistant cannot access the microphone or raises `OSError: [Errno -9999] Unanticipated host error`. The user account should belong to that group, and this command adds it:

```bash
sudo usermod -a -G audio $USER
```

After running the command, the user logs out and back in.